Verification starts with a session when self-hosted Claude Managed Agents on Kubernetes has been configured for `runc`, the standard container runtime. Running a session starts a sandbox, which gives you a pod to inspect. That pod should sit on one of your sandbox nodes and have `runc` as its runtime class. The RuntimeClass itself should report `runc` as its handler, which you can see with `kubectl get runtimeclass runc`.